Priya maintains a scheduling tool that connects to Zoom, and she wants working code for renewing the access tokens her app uses. She opens the token-refresh example in the OAuth skill of the partner-built Zoom plugin for Claude, part of Anthropic's knowledge-work-plugins repository on GitHub. The file, `skills/oauth/examples/token-refresh.md`, contains no implementation of its own. For implementation details it sends readers to the skill's concept page on OAuth flows, `../concepts/oauth-flows.md`, and to Zoom's official samples.

It lists four official sample repositories on GitHub:

- https://github.com/zoom/oauth-sample-app
- https://github.com/zoom/server-to-server-oauth-token
- https://github.com/zoom/server-to-server-oauth-starter-api
- https://github.com/zoom/user-level-oauth-starter

With nothing to copy from the example itself, Priya's next step is to read the oauth-flows concept page and then look through those four Zoom repositories for the details she needs.